Reasoning carries across a Messages API tool loop only if the application hands it back. When tool results go to Claude, the thinking blocks from its response, which hold its reasoning, must be in `messages` too, unedited and including empty blocks. Done correctly, Claude can reason between one or several tool calls and hold on to that reasoning over turns. A forced tool call skips thinking or returns an error. The mode used for this pattern is adaptive thinking, set here for Claude Opus 5.6 in the Python SDK:

```python
second = client.messages.create(
    model="claude-opus-5-6",
    max_tokens=16000,
    thinking={"type": "adaptive"},
    messages=messages,
)
```